**How an MCP server answers a POSTed notification**

A POST whose body is a JSON-RPC notification has two possible outcomes on the Streamable HTTP transport of the Model Context Protocol (MCP), revision 2026-07-28. Rejection requires an HTTP error status such as `400 Bad Request`, and the server has the option of adding a JSON-RPC error response that lacks an `id`. Acceptance requires a reply with no body at all, under the status code `202 Accepted`.